**Missing code output in a Code Mode session**

Output that never arrives from Claude's JavaScript may have been withheld by one of your hooks. In Claude Code's experimental Code Mode, on versions before v2.1.328, code output can reach a `UserPromptSubmit` hook as though it were a prompt, and the hook can block it. If all you get from Claude is the hook's stated reason, have Claude quote the full message that came back. The text that confirms this cause is `UserPromptSubmit operation blocked by hook`.